Every time a UX designer at a travel company hands off a checkout flow, developers return with questions: what appears when the payment fails, or when the session times out? She would rather catch these gaps before anyone starts building.

Anthropic's Product Design team found an unexpected use of Claude Code that fits this problem, reported in "How Anthropic teams use Claude Code" on July 24, 2025. The team used the agentic coding tool to map out error states, logic flows and system statuses. The maps let them identify edge cases, the unusual situations a product still has to handle, during design rather than discovering them in development.

Anthropic said this fundamentally improved the team's initial design quality and saved them hours of debugging later on.